# How to bring a claude.ai workflow into a Claude Tag channel

Suppose you have a weekly reporting workflow in claude.ai: a Project with instructions, a skill, and a custom MCP server. You want Claude Tag to do the same work in a Slack channel. Each piece has to be set up again on the channel side.

1. **Take stock of what stays behind.** Connectors, skills, and MCP servers in your own claude.ai or Claude Desktop account don't become part of the channel's configuration. Claude Tag keeps its own connectors, plugins, and skills per scope (a channel, a workspace, or the organization), and the channel's connectors won't show up in your personal list in claude.ai either.

2. **Move the Project's guidance into custom instructions.** In Slack, Claude ignores a Project's instructions and knowledge, and there is no way to point a channel at a Project. Write the conventions and output formats into the channel's custom instructions. Claude reads them in every session at that scope and ranks them above channel memory. Channel members edit them from the Configure page. A Claude Tag admin can set them for a workspace or channel, and an Owner for any scope.

3. **Supply the process as a skill or plugin.** Skills teach Claude to use a tool or follow a process, and a plugin packages one or more of them. They are set on the **Skills and plugins** tab under **Claude's access**, in a bundle, in a skills repository, or on the channel's Configure page.

4. **Ask for the MCP server to be connected.** A tool missing from the **Add a connector** list can still be made available to Claude Tag, and that includes a custom MCP server.